**Q: Suppose I clone a repo that has a symlink committed in it, pointing somewhere outside the project. What does Claude Code do if a shell command writes through that link?**

It stops for you. Claude Code 2.1.287 changed the handling of a shell write that passes through a repo-committed symlink, meaning a symbolic link checked into the repository. When such a write lands on a sensitive file or goes out of the working tree, Claude Code names where the write lands and waits for a person.

The changelog adds that this holds "on lines with a `~` target too", so a command line whose target uses `~` gets the same treatment.